A business owner who wants to know how a public website looks to search engines and AI does not have to connect any tool first. Fetching the site's pages, reading their HTML and writing down what turns up is enough to run the check. That procedure is the audit checklist of the seo-ai-visibility skill, which ships in the Small Business plugin that Anthropic publishes in the anthropics/knowledge-work-plugins repository on GitHub.